**Q: I assumed Temper was an Anthropic feature that ships with Claude Code. Am I wrong about that?**

You are mistaken on who made it: Datadog built Temper. The description of Datadog's Code with Claude session calls it a constrained framework that produces secure, reusable tools, and says those tools compound across sessions and teams. The contrast is with what Datadog had been seeing: as its AI coding sessions grew more ambitious, the tools they produced for verification, debugging and orchestration sprawled into unmaintainable one-offs. The connection to Claude Code is that the session covers how Datadog built a universal machine tool for Claude Code, which by the same description drove two-thirds of AI coding tool usage among Datadog's engineers.